A graduate student, blocked from signing in to the Claude mobile app by an age message, goes looking for the place where Claude keeps her date of birth so that she can check it. She wonders which account actually holds the number that caused the trouble.

It is her Google account or Apple Account. The age information that the Claude mobile app's minimum age check relies on is managed there. The app store on her device (Play Store or App Store) draws on that account information, and when it identifies someone as under 18, the app shows the message, since Claude accounts require users to be at least 18. Anthropic cannot see or change app store account information. If the age is wrong, the student contacts the appropriate support team for her device.